Before handing a fresh Linux server to her team, a systems administrator wants to know which system packages must be present for their commands to run confined. The team uses Anthropic Sandbox Runtime (srt), which enforces filesystem and network restrictions on processes. On Linux it requires three packages: `bubblewrap` as the container runtime, `socat` as the socket relay for proxy bridging, and `ripgrep` as the fast search tool for deny path detection. On Ubuntu or Debian she runs:

```bash
apt-get install bubblewrap
apt-get install socat
apt-get install ripgrep
```

The package names are identical on the other distributions that the README lists. Fedora uses `dnf install`, as in `dnf install socat`, and Arch uses `pacman -S`, as in `pacman -S ripgrep`.